HIPAA readiness on an organization is one of three conditions that raise the chance of schema compilation errors for Claude requests with a JSON output schema. The second is a workspace with a customer-managed encryption key. The third is the platform: Claude Models on Google Cloud (Google managed) or Amazon Bedrock. The errors in question are the 429 and 529 responses returned before Claude runs. In these conditions they are more likely even when only one schema is in use, so the requests should be sent more slowly.